**My Claude agent is pinned to an older skill version and I'd like to inspect that one. Do I add a query parameter to the Get Skill call?**

The version goes in the path, and it has a dedicated operation. In the Claude Platform Skills API, Get Version retrieves one version of a skill:

```
GET /v1/skills/{id}/versions/{version}
```

Two values are required: the skill's ID for `{id}` and the version you want for `{version}`. Get Skill is the shorter `GET /v1/skills/{id}` and addresses the skill, not a particular version. If you aren't sure which versions exist, List Versions at `GET /v1/skills/{id}/versions` is the call to make first. The same version path with `DELETE` is Delete Version.